Kofi, a QA analyst for a hotel group, is writing the pre-launch checklist for a chatbot that now appears on the website and inside two phone apps. The embedding is done and the bridge handlers are injected. He wants to know what remains.

Two steps close the "Virtual Agent Campaign Web and Mobile Wrapper" flow in the Zoom plugin, a partner-built Claude plugin in the GitHub repository anthropics/knowledge-work-plugins. Step five is to apply URL governance, meaning the handling of how links open, consistently for `_self`, `_blank` and `window.open`. Step six is to release with shared monitoring for engagement start/end metrics.

Both steps serve the flow's purpose, which is one Zoom Virtual Agent campaign strategy across the website and native mobile wrappers. Kofi adds the three link cases to his checklist for web, Android and iOS, then lists shared engagement start/end monitoring as the release item.